**Spam and repeat issues: what does the claude-cookbooks review-issue command do with them?**

The two are handled differently in `.claude/commands/review-issue.md` in anthropics/claude-cookbooks. For spam or noise, meaning gibberish, test posts, off-topic content or malicious intent, Claude is told to recommend closing the issue without comment and to flag any security concerns. For duplicates, meaning issues that already exist or have been addressed, Claude is told to reference the original issue or pull request and to close as duplicate if appropriate. In both cases the command asks the user for approval before an issue is actually closed.